**Q: Should I write my own cleanup job for stale versions and half-finished uploads in our EFS storage bucket?**

The lifecycle rules already handle both. The setup file for customer-owned storage in Enterprise Frontier Safeguards (EFS, in beta) adds these housekeeping rules to the Amazon S3 bucket:

| Target | Action |
| --- | --- |
| Old versions under `slab/` and `media/` | Deleted after 3 days |
| Incomplete multipart uploads | Stopped after 7 days |
| Inventory reports | Expired after 14 days |
| Leftover delete markers | Removed |

Separate lifecycle rules cover Transcripts and Safety Case files. The bucket policy also denies permanent deletes of object versions under `slab/`.